**Relaunch to update on Windows**

**Relaunch to update** shows in Claude Desktop on Windows for installs from the `.msix` package, when `disableAutoUpdates` (the key that stops automatic updates in a third-party, or 3P, deployment) is set and a newer version has been installed on the device. Clicking it closes Claude Desktop, and Windows may then open the newer version. The reopening isn't guaranteed. If Claude Desktop stays closed after the click, the person opens it again and gets the newer version.